# Comparison: `safeguards_storage` and `transcripts_storage`

In the `anthropic_beta_workspaces` data source of the Anthropic Terraform provider (public beta), each Workspace item has two storage attributes under `inference_data_privacy`. They use the same nested names, `external`, `internal` and `none`, but they cover different data, and `internal` has a different outcome in each.

**What each covers.** `safeguards_storage` concerns the data that Anthropic's safeguards systems retain for the Workspace. `transcripts_storage` concerns copies of the Workspace's transcripts together with its cases, meaning Anthropic's safety findings about those transcripts.

**`external`.** Here the two behave alike. Retained safeguards data goes to the External Storage that `external_storage_id` names, and copies of transcripts and cases likewise go to the External Storage named by the `external_storage_id` in their own `external` block.

**`internal`.** For both attributes this means no External Storage. Under `safeguards_storage`, the retained data still has a destination: Anthropic's storage or, on a cloud provider's platform, that provider's storage. Under `transcripts_storage`, having no External Storage means that no copies are made.

**`none`.** Under `safeguards_storage`, `none` means that the organization's zero data retention applies to the Workspace. That holds even if External Storage is still attached. The provider's reference page also lists a `none` attribute under `transcripts_storage`, but it gives no description of its meaning there.

**Timing.** A recent change to where transcript copies and cases go may not have taken effect yet, and the same warning applies to the safeguards data.